When several writers and campaign owners create content in Claude Cowork, a common brand baseline lets reviews deal with ideas and leave tone alone. That baseline consists of the team's voice rules, its library of calls to action (CTAs) and its standard list of assets. All three travel together when you share your customized version of the Marketing plugin's /draft-content skill.